Anish Chadalavada, co-founder of the enterprise marketing execution platform Gradial, described where the company is heading in Anthropic's customer case study. "The broader direction is toward more intelligent execution," he said. He contrasted the present with his forecast for the future: "Today, a marketer assigns a job and Gradial executes it. Tomorrow, marketers lay out the strategy and vision, and agents proactively execute it, recommend optimizations, and make improvements continuously."